On Docker Compose, an operator who wants the Claude Enterprise MCP tunnel proxy to verify `https://` routes with a CA bundle has two places to edit. The bundle file goes into the container by way of a read-only bind mount on the `mcp-proxy` service. Its path goes in `ca_file`, nested under `tls` and then under the one `upstream` key, which stays at the top level and is never duplicated. The file that holds this field, along with the proxy's other fields, is `config/mcp-proxy.yaml`.